**A finished run can still be a wasteful one**

Completion alone does not show that a long-running agent manages its context well. A large enough window may let the agent reach the end, yet every turn along the way processes the full pile of earlier reads and messages, and each of those turns is paid for. Move that workload to a smaller window and it stops partway through. The Claude API feature that avoids carrying the full pile is compaction, the `compact_20260112` context edit (beta `compact-2026-01-12`), which replaces old history with a summary.